**CONTRIBUTING: Shared Agent Skills Repository**

This repository holds our team's Agent Skills. Each Skill has a `SKILL.md` file of instructions for Claude and may bundle scripts or templates.

**How these Skills reach Claude**

- *Claude Code:* Skills are read from the filesystem, either per person (`~/.claude/skills/`) or per project (`.claude/skills/`).
- *Managed Agents:* we mount this GitHub repository on the session and load Skills from it. Attaching them in the agent's `skills` array is the supported alternative.
- *Messages API:* a Skill must be uploaded to the API separately, since custom Skills do not sync across surfaces.

**State your target surface**

Open each pull request by saying where the Skill will be used. The runtime environment differs among claude.ai, the Claude API and Claude Code, and a Skill has to be planned for the constraints of the surface that hosts it. A passing test on your laptop shows only that the Skill works in Claude Code.

**Rules for Claude Code Skills**

Such a Skill can use the network as freely as any other program on a teammate's computer. Keep package installs local. Reviewers will reject global installs, which are discouraged because they can interfere with the user's machine.

**Rules for Claude API Skills**

For every third-party package that a script imports, look it up in the list of available packages in the code execution tool documentation, and note the result in your pull request. Only pre-installed packages exist there, and a Skill cannot add new ones while it runs. If your package is missing, rewrite the script with a listed one or restrict the Skill to Claude Code.